# Why a Claude draft in Outlook waits unsent

A draft that appears in Outlook's own compose pane and waits there for review is the normal result of asking Claude for a reply, a reply-all, or a forward. Recipients get attention too: whether to answer one person or everyone is decided deliberately, and a warning comes first if someone from outside the thread is about to be added. A sample prompt is "Reply-all thanking everyone and confirming Thursday works". This behavior belongs to Claude for Outlook, the add-in for Pro, Max, Team, and Enterprise plans and third-party platform connections; the Free plan lacks it.